A response without a thinking block remains possible on the Claude API even at the strongest setting, since Claude itself judges on each request whether reasoning is worthwhile. A developer shifts how often and how deeply it reasons by moving along a five-step scale: `low`, `medium`, `high`, `xhigh`, `max`. That scale is effort. It is the primary lever on adaptive thinking, so choose it first and turn to other adjustments afterward.